An engineer inherits a service whose Claude Messages API calls all specify a thinking budget, and there's no time to migrate them this month. A colleague needs reasoning from an earlier Claude model that turns down adaptive thinking. Both may carry on with a fixed `budget_tokens` value, the first only until migration is possible and never on Claude 4.7 or later, where it returns a 400 error. Theirs are the two cases in which the deprecated extended thinking feature remains the right choice; adaptive thinking covers the rest.